A public library network has its catalogue search available at an MCP (Model Context Protocol) endpoint. A developer building a reading-recommendation assistant wants a Claude agent to use it, and is hunting for the field where the address and the access key belong.

In Claude Managed Agents, the address goes on the agent and the key does not. The Python call `client.beta.agents.create` takes an `mcp_servers` list, in which an entry has a `type` of `"url"`, a `name` and a `url`. No authentication is written there, because MCP credentials are kept in a vault that a session attaches through `vault_ids`.

```python
agent = client.beta.agents.create(
    name="MCP Agent",
    model="claude-opus-5-6",
    mcp_servers=[
        {"type": "url", "name": "my-tools", "url": "https://my-mcp-server.example.com/sse"},
    ],
    tools=[{"type": "mcp_toolset", "mcp_server_name": "my-tools"}],
)
```

Agents are persistent, so this call belongs in setup code, with `agent.id` stored and reused for each session.